**The totals Claude gave me from QuickBooks seem off. Since it happened inside Claude, I should go to Claude support, shouldn't I?**

Not necessarily. When numbers look wrong in Intuit QuickBooks in Claude, start by comparing them with what you see in QuickBooks itself. If the data is wrong there too, contact Intuit.

Support is divided by topic. Intuit handles your Intuit sign-in, your QuickBooks subscription, and the data in QuickBooks; reach it through QuickBooks support at https://quickbooks.intuit.com/learn-support/en-us. Claude support handles your Claude account, your Claude plan, and installing the plugin.